A maintenance manager keeps all work orders in software that is not among the plugin's four connectors. He needs to know how that data gets in, and what to ask IT for.

Claude for Manufacturing, an Anthropic plugin, works with Microsoft 365, Oracle NetSuite, Infor M3 and Autodesk Fusion connectors. Anything else, such as a CMMS, MES, historian, quality system, planning tool, or a different ERP or CAD, reaches the plugin as a scheduled export into a folder until it is connected.

To go further, he says "connect our CMMS" or names the system. That triggers the `custom-connector` skill, which works out the best available path and writes either the setup steps or the export specification for IT. Limble, for example, publishes its own MCP server. The `onboarding` skill also reports the options for every named system at the end of setup.